**I manage a delivery team rather than write code. Does integration for these AI coding agents stop at developer tools, or does it reach the things I look at too?**

It should reach further, according to Anthropic's Code Modernization Playbook. The playbook says integration for an agentic coding solution extends beyond development tools to cover the entire software delivery lifecycle. As examples it lists project management systems, testing platforms and monitoring systems, all of which the solution should connect with. The stated purpose of this wider reach is to make sure AI assistance enhances existing workflows rather than disrupting them. Anthropic offers this as part of its guidance on choosing a tool for code modernization, under the heading of working with all your tools.